**Q: Latency matters a lot to us, so we use fast mode on Claude Platform. Before we enable fallback, what should we look into?**

Find out which speed the fallback attempt will run at. A fallback attempt is the one in which another model takes over a request that Claude refused, and when fallback is combined with fast mode, specific rules decide its speed. Don't assume the answer from the speed of the original request. What you need to set is specified for each way of falling back, so settle on your approach first, such as the server-side `fallbacks` field or the client-side SDK middleware. The Fallback with fast mode reference gives the speed rules and the settings for each way.